**How to Prepare a Mac for MacOS-MCP**

MacOS-MCP, found in the Claude marketplace, is an open-source MCP (Model Context Protocol) server that links AI agents to the macOS operating system for desktop interaction. It is distributed under the MIT license as a focused Python package, and its listing describes the setup as minimal. Four minimum requirements have to be met before it runs.

1. **Check the operating system.** The Mac needs macOS 12 or higher.

2. **Check Python.** Version 3.11 or higher is required.

3. **Install UV.** UV is a package manager, and MacOS-MCP relies on it to run the package in a managed Python environment. The listing gives this installation command:

```
curl -LsSf https://astral.sh/uv/install.sh | sh
```

   Anyone who needs more detailed installation instructions is directed to the UV documentation at https://docs.astral.sh/uv/.

4. **Grant Accessibility permissions.** The permission goes to whichever program runs the MCP server. When the server is started from a terminal, the terminal needs Accessibility permissions. When another application runs the server, that application needs them.

The two version numbers are minimums, so later releases of macOS and Python also satisfy them. A Mac on a macOS version below 12, or one that has only a Python version below 3.11, does not meet the requirements.

The marketplace page for this lightweight server carries an "Add to Claude" link, which opens in a new tab.